**Turn on Claude Science** is the option that a user on a Pro, Max or Ultra plan selects to enable Claude Science, the beta set of scientific research tools in Claude. The user goes to claude.ai/science, selects **Turn on Claude Science**, and follows the steps to set it up. Team and Enterprise plans work differently, because an Owner sets up Claude Science for the organization first.